**Self-hosted Managed Agents and ZDR: never eligible?**

*I heard Managed Agents is excluded from zero data retention across the board, and that old sessions get cleaned up for me anyway.*

Both points need a correction. As a rule, Claude Managed Agents (beta) is not eligible for zero data retention (ZDR), but there is one exception: self-hosted Managed Agents under Legacy ZDR. Outside that case, treat the feature as not eligible.

On cleanup, sessions are stateful resources, and their transcripts persist until you delete them. If you want last month's test sessions gone, the deletion is a step that you take yourself.